"Is a third of a second real?" asks the developer of a wedding-toast writer on the Claude API, after a prompt tweak nudged the typical wait down by that much. One run of each version cannot answer the question, because nothing shows how much the timing moves on its own.

The fix is to run the current setup twice on the eval, the project's set of tasks scored for quality. The gap between those two runs of an unchanged setup is the noise. Suppose they land half a second apart. The tweak's third of a second falls inside that gap, so the honest finding is "can't tell". That differs from "no change": the tweak may help, hurt or do nothing, and this measurement cannot separate those cases. "Can't tell" is a legitimate result and is reported as one.